**`disableWindowsBashCommandSplit`**

`disableWindowsBashCommandSplit` is a Claude Code setting for Windows. It stops Claude Code from splitting a long Bash command into multiple arguments. The key has `Managed` scope, which means it belongs only in the settings an organization deploys and cannot be placed in a user, project, or local settings file.